Wedding planners use one app for two jobs: short vendor emails written through Messages API requests, and long seating-chart work done in Managed Agents sessions. Its developer wants both jobs visible in the monitoring dashboard the team already pays for, and he needs to know which hosts allow that.

The feature is OpenTelemetry tracing, which records each request as a trace made of steps called spans, viewable in an existing observability platform. Its support splits the platforms into two groups.

- Messages API and Managed Agents: the Claude API, Claude Platform on AWS, and Claude Models on Google Cloud (Anthropic managed).
- Messages API only: Amazon Bedrock, Amazon Bedrock (bedrock-runtime), Claude Models on Google Cloud (Google managed), and Microsoft Foundry.

Since the seating-chart job runs on Managed Agents, he chooses from the first group. Every listed API is traceable on all models.